One reason to restrict who creates and holds admin keys in a Claude Console organization is a permission that can't be omitted: reading and responding to the organization's Safety Cases. Timing determines whether a key has it. Any Console Admin API key made during a period when the organization has the Safety Cases API available includes that ability.